A startup's technical founder runs Claude Sonnet 4.6 at its highest reasoning setting to drive office software, and she wants evidence before moving to a newer model. Anthropic reported relevant results on May 13, 2026, in "Best practices for computer and browser use with Claude". In its testing on the OSWorld Verified benchmark, Claude Opus 4.7 outperformed all Claude 4.6 family models at equivalent token usage and effort settings. Effort is the level, from low to max, that controls thinking depth. The comparison closest to her setup is that Opus 4.7 on low effort scored similarly to Sonnet 4.6 on max while using about one tenth of the tokens per task. Anthropic called Opus 4.7 "the obvious choice" for difficult tasks, and noted that its findings come from internal experimentation and may be updated.